Omar has just joined a subscription meal-kit company as a product manager. In his first week he faces an unfamiliar table, a question from his director about revenue, and a retention query that must run in the company's own flavor of SQL.

Three slash commands in Anthropic's Data Analyst plugin (anthropics/knowledge-work-plugins) match these jobs. `/explore-data` profiles and explores a dataset to understand its shape, quality and patterns, which suits the unfamiliar table. `/analyze` answers data questions, from quick lookups to full analyses, which covers the director's request. `/write-query` writes optimized SQL for the user's dialect with best practices, and the README's example names the warehouse in the request:

```
/write-query I need a cohort retention analysis -- users grouped by signup month,
     showing what % are still active 1, 3, 6, and 12 months later. We use Snowflake.
```